**Does the Compliance API's Security posture endpoint work for a Claude Console organization? The ID is definitely right, yet I only see 404s.**

It doesn't. Security posture is not available to a Claude Console organization, and the endpoint reports that as 404 `not_found_error`. A correct ID can return 404 for several availability reasons:

- The organization is not on Claude Enterprise, or Security posture is not available to it.
- The Security posture page has been turned off for the organization.
- Security posture is available, but the endpoint does not serve that organization.
- Availability could not be checked.

In the last case a later request can succeed, although you should not retry immediately. All of these share one response body, so the error won't tell you which applies.